"Independent data processor" describes Anthropic's role for inference data on Claude Platform on AWS. The role is held differently on Amazon Bedrock, where AWS is the data processor and Anthropic keeps neither inference inputs nor inference outputs. Migrating an integration from Bedrock to Claude Platform on AWS therefore changes the company that processes the data, even though both offerings are reached through AWS.